Bedtime stories appear word by word in a children's reading app, while quick background requests suggest titles. On busy evenings the title suggestions stall until some story ends. The Java backend uses one six-thread pool for everything related to Claude.

The Anthropic Java SDK has two separate executor settings. The `streamHandlerExecutor` runs the handlers of async streams, the responses that arrive in chunks. The `completionExecutor` starts async requests, processes their responses and runs chained callbacks.

An async stream does not borrow a thread briefly: it holds one `streamHandlerExecutor` thread until the stream ends. When a single bounded pool fills both roles, six stories can occupy all six threads, and every other async call is delayed.

The fix is to stop passing the same bounded executor to both settings. With them separate, long stories cannot use up the threads that title requests depend on.